**Prerequisites for the self-hosted Claude Managed Agents Compose quickstart**

The Docker Compose quickstart for self-hosted Claude Managed Agents requires these items:

- The release archive.
- A Claude API key, created in the Claude Console, which the server uses for model calls.
- The latest version of Docker Engine with the Compose plugin. The command is `docker compose`, not the older `docker-compose`.
- `openssl` and the `ant` CLI, both on the machine where Docker runs.